**"Add payment method" and "Set as default" in Claude**

"Add payment method" and "Set as default" are two controls in Settings > Billing for Claude Pro, Max, and Ultra subscriptions purchased on the web. The first saves another card to the account. The second sits in the three-dot menu, labeled More actions, next to a saved card, and choosing it makes that card the default payment method.